# Decision guide: behavior changes to check when moving to Claude Code 2.1.274

**Is the install on Bedrock, Vertex or Foundry, or is telemetry disabled?**
If so, it now defaults to the v2 MCP (Model Context Protocol) client and MCP 2026-07-28 negotiation with direct HTTP servers, as other installs already did. To opt out, set `MCP_SDK_GENERATION=v1` or `MCP_PROTOCOL_NEGOTIATION=legacy`.

**Does any `.mcp.json`, settings, plugin or agent file contain a `"type": "sdk"` MCP entry?**
Expect a warning, and expect the entry to be skipped. In-process servers can be registered only by an SDK host application.

**Does a plugin or marketplace repository keep files in Git LFS?**
Clones now leave those files as pointers and do not download them. If the real contents are needed, fetch them inside the checkout:

```bash
git lfs pull
```

**Does the team run `/code-review`?**
The change depends on the model. For every model that has no tuned settings of its own, the command uses leaner inline review prompts in place of spawning many review subagents.

**Does a workflow rely on Claude reacting to artifact updates?**
An artifact here is a page published with the Artifact tool. In local sessions, a new version published elsewhere no longer starts a turn, and Claude finds out about it from a later Artifact tool result. A publish built on an older version is stopped before it is sent, and the newer page is supplied to merge.